A warehouse shift coordinator has just received a forklift certificate for one of her operators, along with a signed form from a new hire. Both documents need to end up in the company's Paycor records, and she would like to ask Claude to handle the filing.

For that job, the Paycor WISE Assistant plugin for Claude includes the `upload-to-wise` skill. The plugin brings Paycor's AI-powered WISE Assistant into Claude, and this skill is meant for cases where a user wants to put a document into their Paycor records. Its description gives example requests such as "attach this certificate to employee Z" and "upload this signed form to Paycor", and it also mentions filing a W-4. The coordinator can phrase her requests the same way, naming the operator for the certificate and asking for the signed form to be uploaded to Paycor.